Comparing two identifiers sorts out a rejected follow-up tool result in the Claude Messages API: the result's `tool_use_id` and the `id` of each `tool_use` block in `messages`. A match shows that the call received a final first result and was never async. No match leaves three possibilities, which are a wrong ID, a call that a message thread contains, or messages that were removed from the history. This lookup is the starting point whenever the 400 error ``unexpected `tool_use_id` found in `tool_result` blocks`` appears.